One agent on a self-hosted Claude Managed Agents server keeps doing risky things, and you would like the server to step in by itself. It can: when a risk detection check counts three or more high-risk sessions for an agent in 24 hours, the server pauses that agent. The catch is that any sessions in progress stop too, which is why you should go through your agents' findings beforehand. The option to turn on is automatic pause.